**Comparison: how a recorded Claude demonstration copes with a changed interface**

A demonstration recorded on one day may be replayed against an interface that looks different. Anthropic's May 13, 2026 article "Best practices for computer and browser use with Claude", written for the Claude 4.6 family (Opus 4.6, Sonnet 4.6, Haiku 4.5) and Opus 4.7, addresses this in the recorded data, in the playback instructions and in the playback mode.

**Selectors versus coordinates.** A selector is a CSS selector or XPath that identifies an element, and coordinates are an x and y position. Recording both is intentional. Selectors are more robust to layout changes, while coordinates supply a visual fallback that Claude can use when selectors break. Viewport dimensions are stored beside them so that coordinates can be scaled when the playback environment differs from the recording environment.

**Recorded screen versus current screen.** The sample `<demonstration_context>` prompt, the block that explains the recording, has Claude review all steps and screenshots and then take its own screenshot to see the current page state. Claude is told to find the blue-highlighted element in its current view, to follow the same sequence of actions while adapting to differences, and to use judgment to find equivalent elements if the UI has changed significantly.

**Strict versus Adaptive.** These two playback modes respond to change in different ways. Strict mode calls for following the steps exactly, and for stopping and reporting when the UI has changed too much; Anthropic recommends it for compliance-sensitive workflows where the exact sequence matters. Adaptive mode treats the demonstration as a guide and adjusts to the UI. Anthropic names it the best default for most use cases, citing graceful handling of minor layout shifts, updated button labels and reorganized menus.